Two of the four Zoom Contact Center endpoints for listing recordings have a non-admin scope listed next to the admin one, according to the granular OAuth scopes reference in the partner-built Zoom plugin for Claude. Those two are List a user's recordings and List queue recordings, which show both of these:

```
contact_center:read:list_recordings:admin
contact_center:read:list_recordings
```

The other two, List recordings and List engagement recordings, show only the first line, `contact_center:read:list_recordings:admin`.